Three severity groups organize linter findings in the `code-quality` sample plugin from the plugin-structure skill (plugin-dev, anthropics/claude-plugins-official): critical issues that must be fixed, warnings that should be fixed, and optional style suggestions. For every finding, Claude is told to give the file path and line number, describe the issue, and add a suggested fix when available. Before that, it is to work out the project type and which linters are installed, and run them, with ESLint, Pylint and RuboCop named as examples. These instructions form the plugin's `lint` command.